Skills in Atlan's Analytics Agent plugin share a set of commands covering a job's state, questions, sources, metrics and chips. These commands come into play only when one of the Analytics Agent skills calls for running one, and they do not serve a standalone request. The collection is called the Analytics Toolkit, and its skill name is `analytics-toolkit`.